**A client asked me to benchmark `claude-mythos-5-2` against `claude-fable-5-2`. I freelance and have no special Anthropic access. How do I run the Mythos half?**

You can skip it, because the two IDs point at the same model. Claude Mythos 5.2 and Claude Fable 5.2 share capabilities, limits, per-token pricing and API behavior, including the history-editing check that is enforced for every account. What separates them is who may call them. Claude Mythos 5.2 is available only to organizations verified through one of Anthropic's verification programs, such as the Cyber Verification Program, and it should be used only when the organization has that access. Everyone else calls `claude-fable-5-2`, which is open to all customers.